**Reading long plugin usage results**

The Claude API's Get Plugin Usage endpoint returns 100 results per page unless told otherwise, and a caller can choose any page size between 1 and 1000. To continue past one page, the caller takes the `next_page` field of the response, an opaque cursor, and sends it back on the next request. The page size is set through `limit`, and the cursor goes in `page`.

```
GET /v1/organizations/analytics/plugins?date=2026-03-02&limit=1000
```